An ablation test tells you whether an eval measures the lever you intend to pull in a Claude API application. Pick the mechanism the score should depend on, such as a tool, a memory store or an instruction file, and test it in both states. With the mechanism disabled, the score must drop. With it enabled, the transcripts must show it actually engaging. Both observations are needed to conclude that the mechanism is wired into the eval.